Starting in the Google Cloud console, opening the Claude Console from there, and working through the own-key steps for adding cloud resources is how one group of customers sets up a customer-managed key (CMEK), an encryption key they hold themselves. They can use the key without a bucket, and they need `roles/claude.admin`. This is the route for Claude Models on Google Cloud (Anthropic managed). Customers of Claude Platform on AWS follow a different set of CMEK steps written for that platform.